After taking over a DAO's books, a new finance hire finds old mappings left by a predecessor and wants them cleared out before a fresh set goes in.

The `tres-erp-rule-suggestions` skill in the TRES Finance plugin for Claude Code describes how to delete existing Tres Finance ERP rules before applying new ones, using the tres-finance MCP server. Claude first fetches the current rules with `erp { customRules }`. Each rule returned has an `identifier` field. For every rule to be removed, Claude calls the `deleteRule` mutation with that identifier in place of `rule_id`:

```graphql
mutation { deleteRule(identifier: "rule_id") { status } }
```

Deletion happens one rule at a time, and the skill requires Claude to confirm with the user before deleting. The new hire approves the removal before any of the predecessor's rules are deleted.